The Claude Console procedure for creating a Developer API key (open the API keys page, click **Create key**, then copy and store the key) applies to the Claude API. It does not cover using Claude through a cloud platform. Developers who reach Claude that way follow the authentication steps of their cloud platform instead.